Teams taking a prototype into production at scale are the audience for the support offering described under "Scale with enterprise support and SLAs" on the Claude Marketplace. Expert onboarding, dedicated support and guarantees of uptime are what that heading covers, with SLA standing for service level agreement. The listing that makes these claims belongs to Netlify Enterprise, a deployment platform.